**We reach Claude through Microsoft Foundry and Google Cloud. I was told the refusal troubleshooting advice is only for Anthropic's own API. True?**

That's mistaken. Refusals and fallback troubleshooting, which covers empty responses, repeated refusals, and refusals that no fallback retried, lists stable support on seven platforms:

- Claude API
- Amazon Bedrock
- Amazon Bedrock (bedrock-runtime)
- Claude Platform on AWS
- Claude Models on Google Cloud (Anthropic managed)
- Claude Models on Google Cloud (Google managed)
- Microsoft Foundry

Both of your providers are on the list, and Google Cloud is covered in its Anthropic managed and Google managed forms. One component has a condition of its own: the client-side fallback middleware handles only calls to the beta Messages methods.